Write-only arguments in the Anthropic Terraform provider have names ending in `_wo`. They carry secrets, for example in vault credentials or a deployment's GitHub repository. Each Terraform variable that feeds one of them should be marked ephemeral:

```hcl
variable "github_token" {
  ephemeral = true
}
```

The reason is the saved plan, which records the value of every variable that lacks this marking.